Ifeoma has taken over an internal admin tool at a logistics firm, and her first job is to map out every call it could make to manage the encryption key setups her organization keeps with Anthropic. The External Keys endpoints, in the beta organization part of the Claude API reference, cover this. They manage external key configs for the caller's organization, and all six operations sit under `/v1/organizations/external_keys`:

```
POST   /v1/organizations/external_keys                             create
GET    /v1/organizations/external_keys                             list
GET    /v1/organizations/external_keys/{external_key_id}           get
POST   /v1/organizations/external_keys/{external_key_id}           update
DELETE /v1/organizations/external_keys/{external_key_id}           delete
POST   /v1/organizations/external_keys/{external_key_id}/validate  validate
```

Create and list use the base path. The other four act on one config, so her tool needs that config's ID in place of `{external_key_id}`.